Dana, a support engineer, types the first sentence of a handoff note into a tall text box drawn by her team's Claude Code mod. She presses Enter to begin the second line, and the note submits half-written. The box is a multi-line `Input`, meaning a mod text field with `rows` set to 2 or more, and in the terminal Enter still submits it. To break a line there, Dana has two options. She can type a backslash and then press Enter, or she can press Shift+Enter if her terminal emulator supports that combination. These match the keys she already uses for new lines in the Claude Code prompt. Multi-line fields require Claude Code v2.1.301 or later. On older versions, and in the VS Code extension, the field holds just one line.